**Streaming from the Claude API. `usage`-style metadata at the end, so `input_transformations` is in the last event too, right?**

Look at the beginning first. In a streamed response, `input_transformations` arrives inside the `message` object of the `message_start` event. This array reports thinking blocks that were dropped or let through despite a mismatch, and it's present when you send the beta header `thinking-binding-controls-2026-08-01` to a model that supports thinking.

The exception is a mid-stream fallback. After one, the final `message_delta` event carries the array that counts. Your stream handler should therefore read the value from `message_start`, and, when a fallback happened partway through, use the one from the final `message_delta` in its place.